**Choosing the tier that new hires get**

Fatima handles accounts at a regional health office that hires in waves. After each wave she opens the user list in Claude for Government and moves the newcomers, one by one, onto the seat tier her office manages for general staff.

The **New members start here** option removes that chore. Release 2026.10.01.1 added it to self-managed seat tiers so that an admin could pick the tier new members start on. Fatima turns it on for the general staff tier.

She should keep seats free on that tier. Release 2026.11.05.1 changed seating so that, if the mapped or **New members start here** tier is full, a member who signs in gets no seat, and directory sync (SCIM) doesn't add or re-enable the member. That release also added the option to Anthropic-managed seat tiers.